A newly provisioned Claude user who has not yet authenticated any connectors is working with a Claude that is cut off from their tools and data. Rollout teams can prevent this by setting aside time for the step. One option is to block 10 minutes on calendars on the day of launch, and another is to have teammates take turns offering setup assistance. In Anthropic's guidance for rolling out Claude across an organization, this planned step is the connector authentication moment.